In Claude Managed Agents, Dreams is the feature through which Claude looks back over an agent's earlier sessions and curates its memory. Agents save notes to a memory store while they work, and each of those writes is local and incremental. Session after session, the store therefore collects repeated entries, entries that contradict one another, and entries that have gone stale. A dream is how Claude cleans up that buildup. The feature is a research preview on the Claude API.